Kwame reviews extensions for a newspaper's engineering desk. Reading the JavaScript of a Claude Code plugin, he keeps meeting a bare dollar sign, as in `$.fs.read` and `$.http.fetch`, and he worries that a clever author could hide such calls from an automated check.

The plugin is a mod, which runs code inside Claude Code, and `$` is how a mod's code writes the mods API. That API is the way a mod reaches files, processes, and the network. Running `claude plugin validate` on the plugin's directory lists the API methods the code calls on its `calls:` lines.

Claude Code refuses to load a mod that uses the mods API in a way this command can't read. Kwame should still decline any mod that fails the command, because some other failures don't prevent loading. A mod he allows isn't sandboxed and runs with the user's access.